**Q: I reattached a "Draining" S3 bucket to our Enterprise Frontier Safeguards workspace and the save went through without errors. So Anthropic can write to it?**

A clean save doesn't always show that. Enterprise Frontier Safeguards (EFS, in beta) has two cases where Anthropic skips checking a **Draining** bucket (one that a workspace used earlier and none uses now) before saving: on Claude Platform on AWS, and when the bucket's IAM roles have fixed names, such as `anthropic-efs-ingest`. In either case the save can succeed even though writes are impossible.

That's why a bucket whose roles were removed shouldn't be selected for a workspace until the roles exist again. To spot a failure, watch for new objects under `slab/` or `safeguards-data/slab/` while you send requests.